**Q: I want Claude to stop remembering things for a few weeks, but I'm nervous that turning memory off wipes everything. Does it? We're on the legacy memory setup.**

Only if you choose the option that wipes it. In Claude's legacy memory experience, still used by a small number of Team and Enterprise organizations, clicking the memory toggle offers two choices.

"Pause memory" suits your case. Claude keeps its existing memory but neither uses it nor makes new memories. Conversations you have while paused won't be summarized into memory if you turn the feature back on.

"Reset memory" permanently deletes all memories, including project memories. Once you select it and click "Reset memory," it can't be undone, and Claude starts from scratch when you re-enable memory.